# Design Note: Where the Rust MCP Client Needs Credentials and What It Returns

The client in the Rust version of the Model Context Protocol (MCP) tutorial "Build an MCP client" talks to two parties: an MCP server that provides tools, and Anthropic's Messages API, which provides Claude. Only the second needs an API key, and the code reflects that split.

**The key is read at the point of use.** The `request_model` method looks up `ANTHROPIC_API_KEY` in the environment on every call, then POSTs the history as JSON to `/v1/messages`, sending the key in the `x-api-key` header next to `anthropic-version`.

**A missing key is reported, not treated as a failure.** Because connecting and listing tools take no credentials, `main` does both first. If the variable then turns out to be unset or empty, the client prints how to set it (`export ANTHROPIC_API_KEY=your-api-key-here`) and exits. The MCP connection can therefore be exercised without a key, as in the Python and TypeScript clients.

**Failed responses keep their detail.** `request_model` reads the status and the body text before deciding what happened. A non-success status produces an error carrying both values:

```rust
bail!("Anthropic request failed with {status}: {body}");
```

**Successful responses pass through unchanged.** The body is parsed with `serde_json::from_str` into a `MessagesResponse`, and `Ok(parsed.content)` returns the content blocks exactly as the API sent them. The caller, `process_query`, appends those assistant blocks to the history as they arrived.